An investor doing diligence on a designed-protein program asks a simple question: can software tell us whether patients' immune systems will react against this molecule?

Only in part, according to the honest-limits language of binder-gauntlet, Anthropic's skill for de novo miniprotein binders in the `life-sciences` repository. Immunogenicity is the tendency to provoke an immune response, and `references/honest-limits.md` splits its risk in two. The computable component consists of predicted T-cell epitope content and aggregation. The non-computable components are impurities, route, target biology and pre-existing antibodies.

The same sentence ends by saying that "the decisive assessments are in vitro and clinical." A favourable computed result therefore speaks to one component of the risk and leaves the other four factors untouched. The investor should look to laboratory and clinical assessment for the deciding evidence.